Hiring, contracts and payments stay on Upwork when Claude is connected to it, and the part Claude takes on is the drafting and matching. That division of roles is stated by the listing for the Upwork plugin, the Claude marketplace entry on claude.com that connects Claude directly to Upwork for clients and freelancers.